**Who can issue a key that edits Claude Tag credentials?**

Credentials and network access that people set up in claude.ai can be altered by anyone holding an API key with the `write:claude_tag` scope, so such a key should stay in few hands. Creating one is reserved for a single person, the organization's primary owner, who does it under Organization settings > API (claude.ai/admin-settings/api-access). Bundle management calls for that scope together with `read:claude_tag`. The resulting key authenticates requests to the Claude Tag API, which is in beta for organizations on a Claude Enterprise plan.